**I'm pretty new to hooks. I wrote a Notification hook with the Python Agent SDK that prints `input_data["title"]`. Is it safe to count on that key being there?**

It isn't guaranteed. The input for `Notification` hook events is `NotificationHookInput`, and its `title` string is optional. The fields you can rely on are `message`, the content of the notification, and `notification_type`, the type of notification. Both are required strings. `hook_event_name` is also present and is always `"Notification"`.

Read the title with `.get()` and index the required fields directly:

```python
from typing import Any
from claude_agent_sdk import HookContext


async def on_notification(
    input_data: dict[str, Any], tool_use_id: str | None, context: HookContext
) -> dict[str, Any]:
    title = input_data.get("title", "(no title)")
    print(input_data["notification_type"], title, input_data["message"])
    return {}
```